Before adding anything to Claude, a bookkeeper likes to see precisely which functions it brings along. She owns a home in Canada and is curious about borrowing against its value, so she wants to know whether a rate-comparison add-on covers more than new purchases.

The Claude marketplace listing for the Ratehub Mortgage plugin answers this under the heading "Tools", the named functions that the plugin provides. There are four:

```
get_heloc_rates
get_purchase_rates
get_refinance_rates
get_renewal_rates
```

Going by the names, the tools get rates for a HELOC (home equity line of credit), a purchase, a refinance and a renewal. The bookkeeper's question about borrowing against her home points to `get_heloc_rates` and `get_refinance_rates`, while `get_purchase_rates` and `get_renewal_rates` correspond to buying a home and renewing a mortgage.